`UpdateTaskResult` is the empty acknowledgement that an MCP server MUST return for a successful `tasks/update`, the request that delivers client input to an asynchronous task in SEP-2663 (the Tasks Extension proposal created 2026-04-27).

```typescript
type UpdateTaskResult = Result; // empty acknowledgement
```

The acknowledgement is eventually consistent. The server MAY accept the responses and send it before the status visible through `tasks/get` or `notifications/tasks` reflects them. SEP-2663 is a Final proposal preserved as a historical record, and the current Model Context Protocol specification is authoritative.